**Version requirement of `codeSessionRetentionIncludeSshAndWsl`**

`codeSessionRetentionIncludeSshAndWsl`, the Claude Desktop on third-party (3P) key that makes automatic deletion of idle Code sessions cover SSH and WSL sessions, requires Claude Desktop 18.19841.0 or later. Update each device before you add the key to its configuration. A version that doesn't recognize the key can turn off other settings. On a Linux device, such a version can also leave automatic deletion of idle sessions off.